One request per second and 1,000 per day is the ceiling for Heavy endpoints of the main Zoom REST API at one account tier. At that same tier, Medium calls are capped at 2/sec and 2,000/day, Light calls at 4/sec and 6,000/day, and Resource-Intensive calls at 10/min and 30,000/day. The tier in question is Free, and the figures come from the rate-limits reference of the Zoom Plugin in Anthropic's knowledge-work-plugins repository.